A product team asked Claude in their channel to work on the mobile app's repository, and Claude couldn't add it. Rafael, who operates the runners, logged in to one and cloned the repository with no trouble. He then started rotating deploy keys.

The keys aren't the cause. The team is using a Claude Tag channel session routed to a Claude Code self-hosted environment, which is in public beta on Team and Enterprise plans. For Claude to add a github.com repository to such a session, the channel itself must have access to it, even when the runner can clone it. That access comes from settings on GitHub and in the Claude organization, not from the runner's git credentials.

Rafael should check three things: the Claude GitHub App installation includes the repository, the GitHub organization is linked to the Claude organization, and the repository is granted to the channel.